A public library runs an overnight agent that catalogues donated collections. Each session lasts many turns, and the agent checks with a stronger model eight or nine times, paying again each time for the history that model has already read.

Advisor-side caching fits this workload. In the beta advisor tool (header `advisor-tool-2026-03-01`), adding `caching` to the tool definition caches the advisor model's own transcript across calls within one conversation. In Python:

```python
tools = [
    {
        "type": "advisor_20260301",
        "name": "advisor",
        "model": "claude-opus-5-6",
        "caching": {"type": "ephemeral", "ttl": "5m"},
    }
]
```

Call count decides whether it pays. At two calls or fewer per conversation, writing the cache costs more than the reads recover. Around three calls it breaks even, and further calls increase the gain. The library's single-book lookup tool, a short task, should leave `caching` off.